# Five mistaken beliefs about the Claude Enterprise IP allowlist

A Claude Enterprise organization can restrict its covered apps to trusted IP ranges with IP allowlisting, which is in beta. These assumptions about it are wrong.

**"Any admin can edit the list."** In Claude Enterprise, admins can't change it. An owner or primary owner does so in claude.ai, on the **Organization and access** page under **Organization settings**.

**"Flipping the toggle enforces it."** The **IP allowlist** toggle does nothing until a save. The owner also clicks **Add IP range**, enters addresses or ranges with commas between them, presses Enter, clicks **Save**, and confirms.

**"Our laptops use `10.0.0.0/8`, so we list that."** Private ranges don't belong on the list. Enter the public addresses that traffic exits your network from, in IPv4 or IPv6, either singly (`203.0.113.5`) or as CIDR ranges (`203.0.113.0/24`, `2001:db8::/32`).

**"The save went through, so everyone is covered."** The lockout check looks at the current address of the person saving and nothing else. It ignores colleagues, servers, and wherever that person connects from tomorrow, so every network needs to be listed beforehand. Listing a home or mobile address is also fragile: such addresses often change without notice, and the old entry then stops matching.

**"After 15 minutes the change is live everywhere."** Up to 15 minutes is the general figure. In Claude Enterprise, connections that are already open, the Office add-ins, and Remote Tools can take longer to pick up a change. To verify the list, ask users on each network whether they can still open Claude.